Allowing every paused tool call is never acceptable in a Claude Managed Agents (beta) session. Each pause should get its answer from a person or from a rule the developer has written, and a run with no one watching should get a denial. In a Rust event-streaming loop built on the Anthropic Rust SDK, this logic belongs in a developer-written function, `approve`, which sees the tool's name and its `serde_json::Value` input. Its result maps to `Decision`, an alias for `BetaManagedAgentsUserToolConfirmationResult`:

```rust
let allowed = approve(&call.name, &call.input);
let decision = if allowed { Decision::Allow } else { Decision::Deny };
```